Field technicians use a tablet assistant to get repair steps for farm equipment. Out at the edge of coverage, the signal drops halfway through an answer, and the screen freezes on "Next, loosen the". The current workaround asks the question again.

Claude Managed Agents (beta) offers a way to recover the answer that was already under way. The partial text was a preview built from event deltas, and deltas are not replayed. The reconnect procedure has two steps:

1. Reopen the stream, for example `GET /v1/sessions/{session_id}/events/stream`. Add `event_deltas[]` again if previews are wanted, since opting in is per connection.
2. List the event history with `GET /v1/sessions/{session_id}/events`.

The history includes any buffered events emitted while the tablet was disconnected. Among them is the `agent.message` that the preview was waiting for. The app swaps the frozen fragment for that complete message.